**Why thinking blocks arrive empty on some Claude models**

Four models return summary text in thinking blocks without being asked: Claude Opus 4.6, Sonnet 4.6, Opus 4.5 and Haiku 4.5. Their `display` default in the Claude API is `"summarized"`. Blocks come back empty on Fable 5.2, Mythos 5.2, Opus 5.6, Sonnet 5.6, Opus 5.5, Sonnet 5.5, Haiku 5.5, Fable 5.1, Mythos 5.1, Fable 5, Mythos 5, Mythos Preview, Opus 5, Sonnet 5, Opus 4.8 and Opus 4.7, where `thinking.display` defaults to `"omitted"`. To see summaries on one of those models, such as Claude Opus 5.5, set the value explicitly:

```json
{
  "model": "claude-opus-5-5",
  "thinking": {"type": "adaptive", "display": "summarized"}
}
```